The Microsoft 365 connector that Anthropic hosts is not supported when Claude for Outlook connects through a third-party platform. Such platforms include Amazon Bedrock, Google Cloud Vertex AI, Microsoft Foundry, and an internal LLM gateway. The connector is separate from the add-in's own mailbox access, which reads the open item through Office.js and uses Microsoft Graph for work across the mailbox and calendar. Claude for Outlook itself is generally available through third-party platforms and can be used there without a Claude account.